**Clearing cached legacy settings in Claude Enterprise**

Legacy settings can linger in cache after a Claude Enterprise org moves from Standard and Premium seats to the single Claude Enterprise seat. To prevent that and get a refreshed experience, each person in the org, whether a User, an Owner or the Primary Owner, should wait until the migration has finished and then sign out of Claude and sign in again.